One mis-sorted list is enough to send a rejection to a candidate who was due an interview, and that message cannot be taken back. To guard against this, the hiring-screener skill in Anthropic's small-business plugin has Claude hold all replies for the owner's approval. Its sample summary opens "Ready to send, pending your yes:" and lists 3 interview invites, 2 holds, 31 declines and 4 question emails for candidates who could not be assessed. In the skill's words, "Grouped, so approving forty is one decision. But it is still a decision."